A grants officer at a river conservation nonprofit has to present the year's results to her board. Her director has already signed off on what each slide should say. She wants a design tool that respects that plan and lets her try a second direction from a draft she likes.

The Claude marketplace listing for the Superdesign plugin speaks to both wishes in one line: "Uses approved slide outlines, project context, and branchable drafts you refine." The plan her director accepted is the kind of approved slide outline it names. Project context is the second thing the listing says the plugin uses. Third, the drafts are described as branchable, and the user is the one who refines them. Superdesign does this design work, presentations included, on the Superdesign infinite canvas.